**The example spawn command seems to have forgotten `-e ANTHROPIC_ENVIRONMENT_KEY`. Should I add it so that the worker can authenticate?**

Don't add it, because the omission is deliberate. In the Claude Managed Agents (beta) spawn-script setup, the environment key stays on the host, and the worker inside the sandbox authenticates with the work item's secret, which Anthropic issues for that session:

```bash
exec docker run --rm \
  -e ANTHROPIC_SESSION_ID -e ANTHROPIC_WORK_ID \
  -e ANTHROPIC_ENVIRONMENT_ID -e ANTHROPIC_BASE_URL \
  -e ANTHROPIC_WORK_SECRET \
  -v "/host/outputs/$ANTHROPIC_SESSION_ID":/workspace \
  your-image
```

The agent's commands can read the worker's environment variables, and the key opens every session in the environment. If you launch sandboxes with something other than `docker run`, hand over only these five variables, never the script's whole environment. Running on the secret alone needs `ant` CLI 1.32.0 or later (1.33.0 for memory stores).